**When retries keep returning the same 400 on Claude Fable 5.2**

Automatic retries don't help if a Claude Fable 5.2 request is rejected for an invalid `signature` in a `thinking` block that is "bound to a different conversation." The request body itself has to change. Either take the block out, or have the API drop it by sending this beta header value and setting:

```text
anthropic-beta: thinking-binding-controls-2026-08-01
thinking.block_binding.prefix_mismatch_behavior = "drop_block"
```

Such an error, which opens with a location like `messages.5.content.0`, signals a failed prefix check: `system`, `tools` or earlier messages were changed mid-conversation.